A platform lead at a logistics firm has two teams with related jobs. One team wants to offer its shipment-tracking functions as tools for Claude, and the other has to build the application that connects to those tools. The lead wonders whether each side must write everything from scratch, and whether both have to settle on one programming language to get official libraries.

The MCP project supplies official SDKs for both roles: building MCP servers, which offer the tools, and building MCP clients, which connect to them. These SDKs exist for multiple programming languages, and Python is one of them. If the server team works in Python, the MCP Python SDK gives it servers with minimal boilerplate, tools defined through decorators, JSON schemas generated from function signatures, and type validation and error handling.